`permissions.blockWritesOutsideWorkingDirectories` (Claude Code v2.1.314 or later) does more than make the `Write`, `Edit`, and `NotebookEdit` tools refuse paths outside your working directories. Turning it on affects two worktree tools as well. Claude Code either removes `EnterWorktree` and `ExitWorktree` from the tools Claude has or refuses the calls that Claude makes to them.